**Q: A developer forwarded me this from Claude Code: `ask your administrator to add the address ending in /gateway-sign-in/callback`. Is something broken on our side?**

Not necessarily, since it's a hint. In an Enterprise Admin Console organization, Claude Code shows it while a developer signs in with the browser in any of these setups: a gateway, an Amazon Bedrock proxy, in-app Workforce Identity sign-in, or browser sign-in in place of the `broker` flow.

Ask the developer what the sign-in page says. If it reports that the redirect address isn't registered, you need to register the redirect URI for the terminal. If your sign-in flow is `broker`, add the redirect URI for browser sign-in.